`--browser` is the option that changes which browser the Playwright MCP (Model Context Protocol) server uses in Claude Code. Without it, Playwright drives whichever Chrome is already installed on the machine. Append the option and a browser name after `@playwright/mcp@latest` in the add command, as in this Firefox example:

```bash
claude mcp add playwright -- npx -y @playwright/mcp@latest --browser firefox
```